**A checklist step that says "add a note"**

A developer building a library catalog search tool drafts a team checklist for security sign-offs, and step three says to add a written reason. The parent organization is on a HIPAA-ready Enterprise plan and also uses its own encryption key, which she assumes makes notes possible.

On the Security posture page in claude.ai, a sign-off is an attestation: fields such as the control and value, plus a comment holding a written answer. On a HIPAA-ready Enterprise plan, the fields are stored, but comments usually cannot be saved. Any comment that was saved is stored.

Her key does not change this. A data-handling setting that blocks comments applies even when the organization also uses customer-managed encryption keys (CMEK) or zero data retention (ZDR) for Claude Code. Step three should not depend on a comment being saved.